# Admin reference: chat sharing settings on Claude Team and Enterprise plans

Admins manage how members share Claude chats from Organization settings > Data and privacy, in the Sharing section. One main switch governs two narrower ones.

| Setting | Default | Purpose |
|---|---|---|
| Share chats with everyone in your organization | On | Lets members open a chat to all signed-in members who have the link |
| Share chats externally | Off | Lets members invite outsiders by email |

**Share chats** is the main switch, enabling or disabling chat sharing for the organization. The two settings in the table apply only while it is on. Switching it off also switches off Share chats externally, and people outside the organization don't get their access back.

**Share chats with everyone in your organization** determines whether members can pick "Anyone at [your organization]" under General access in the share dialog. With it off, members can share only with specific people and groups. Chats previously shared with everyone then open only for the people and groups they were shared with, until an admin turns the setting back on.

**Share chats externally** allows members to invite anyone outside the organization. Each invited person signs in with the invited address and gets a view-only snapshot of that chat. Unlike the organization-wide setting, this one can't be undone by toggling: turning it off removes outsiders' access, and turning it on again doesn't restore it.

The external setting isn't offered to HIPAA-ready organizations or to organizations using customer-managed encryption keys. An admin who can't find it should conclude that it isn't available for that organization.

For oversight, admins on Enterprise plans can export audit logs that include sharing activity.